**Try a name, check it, try the next**

A branding tool proposes shop names, then checks each one's web domain and, only if the domain is free, its social handle. Built as a back-and-forth with the model, every "if" and every "next" costs another request.

Programmatic tool calling turns that logic into ordinary Python. Tools are presented to Claude as callable Python functions in a code execution container. Claude models such as Claude Fable 5.2 are trained on large amounts of code, so this format uses an existing strength. Going through the names becomes a loop, "only if the domain is free" becomes a conditional, and passing a name from one check to the next becomes a chained call. This control flow replaces a series of model round trips.

The feature needs the code execution tool, version `code_execution_20260120` or later. Tools provided by an MCP connector cannot be called this way.